Three people at a small museum are drafting a grant application. They pass a file around by email, and by Thursday there are four versions with conflicting edits. One of them also pastes paragraphs into Claude for rewording and then pastes the results back by hand.

Claude Docs is made for this situation. Among the named kinds of artifacts that Claude creates, Claude Docs is the one best for a document that a person, their teammates and Claude all write in at the same time. The three colleagues and Claude can work on the application in one document.

To get one, the curator can name it in a Claude conversation, for example "Start our grant application as a Claude Docs document." She can also simply describe the shared writing job and let Claude pick the kind of artifact that fits.